**Claude Sonnet 4.5 and Claude Opus 4.5 by platform**

Claude Sonnet 4.5 is retired on Anthropic-operated platforms, which means that every request to it there fails. Claude Opus 4.5 is deprecated on those platforms. Partner-operated platforms decide their own retirement schedules, so a model's status needs checking for the platform that you use. One Messages API feature complicates leaving either model: the prefill, an `assistant` message that you write and place last in `messages`. The replacements recommended for Opus 4.5 and for Sonnet 4.5 don't accept it.